**Working with payment links from Claude**

Creating a payment link from a conversation with Claude corresponds to the tool `create_payment_link`, and cancelling one corresponds to `cancel_payment_link`. For looking things up, `fetch_payment_link_details` is named for a link's details and `get_orders_for_a_payment_link` for the orders tied to a link. All four appear in the tool list of the Cashfree connector on the Claude marketplace.